**Choosing where a Claude Tag channel's sessions run**

To make a Claude Tag channel use a specific cloud environment, such as a shared one whose setup script installs extra tools, there are two routes. For a single channel, open the Claude Tag admin settings and pin the environment to it. Alternatively, go to claude.ai/admin-settings/claude-code and make a shared or self-hosted environment the organization's default environment.